Knowing what a coding agent changed, understanding why, and following spending team by team are the audit and cost-control abilities promised in one Claude marketplace listing. The wording there is "See what the agent changed and why, and track spend by team." The product behind that promise is Kilo by Anaconda, an AI agent for planning, writing, debugging and reviewing code.